**Reusing a caching setup from a desktop agent in a web agent**

A team that has tuned Claude API prompt caching for an agent controlling a desktop can carry the same reasoning over to an agent that drives a browser. In both cases the breakpoint marker, `cache_control`, sits on the toolset entry and never in a member's `configs` entry. Both also see the messages cache affected by whether screenshots are present. These two points are the caching considerations for computer use, and they are identical for browser use.